Mei wrote her own instructions for a travel-booking assistant built on the Claude Agent SDK with Claude Opus 5. A colleague told her that Claude Code already tells Opus 5 to hold back on handing work to helper agents, but her assistant hands off constantly.

Her colleague is describing the `claude_code` system prompt preset. With that preset and Opus 5, Claude Code adds a line telling Claude not to call the Agent tool, the tool that invokes subagents, unless asked. When a query has a custom system prompt, or no `systemPrompt` at all, Claude Code doesn't build its system prompt, so the line is absent.

Mei's fix is to take the delegation instruction from the Opus 5 prompting guide, which can go in any prompt, and add it to her own. Because that instruction only steers Claude, she should also set the subagent depth, concurrency and spend limits.